Mateo's agent for a travel agency makes several tool calls per booking query, and on long batches it runs out of context before the queue is empty. He has been splitting batches into smaller files to get through them.

Automatic context compaction in the Anthropic Python SDK (0.74.1 or later) lets one run keep going. Setting the `compaction_control` parameter makes the SDK compress conversation history into a summary whenever token usage exceeds a configurable threshold, which allows tasks to continue beyond the typical 200k token context limit. In the Claude Cookbook demo published November 24, 2025, the agent completed all 5 support tickets without hitting context limits. Each ticket passed through 7 steps: fetch, classify, research, prioritize, route, draft and complete.

With Opus 4.6, Mateo would be better served by server-side compaction, which Anthropic recommends for that model.